# Reference card: tool-call events in Claude Managed Agents (TypeScript SDK)

Three kinds of event ask for a tool, and each kind has its own result event. All type names below live under `Anthropic.Beta.Sessions`.

| Call event | Type | Result event | Field naming the call |
|---|---|---|---|
| `agent.custom_tool_use` | `BetaManagedAgentsAgentCustomToolUseEvent` | `user.custom_tool_result` | `custom_tool_use_id` |
| `agent.tool_use` | `BetaManagedAgentsAgentToolUseEvent` | `agent.tool_result` | `tool_use_id` |
| `agent.mcp_tool_use` | `BetaManagedAgentsAgentMCPToolUseEvent` | `agent.mcp_tool_result` | `mcp_tool_use_id` |

Events that the client sends have the type `BetaManagedAgentsEventParams`, and events read from the stream have the type `BetaManagedAgentsStreamSessionEvents`. Anthropic's reference custom tool loop, which needs `@anthropic-ai/sdk` 1.19.0 or later, marks a call closed as soon as the matching result event arrives.

## Answering an approval request

Any of the three kinds can be in the state `ask`, which means it waits for a decision. The reply has one shape for custom, built-in and MCP calls, and it always names the call with `tool_use_id`:

```typescript
{
  type: "user.tool_confirmation",
  tool_use_id: call.id,
  result: approved ? "allow" : "deny"
}
```

## Returning output

The client sends output for custom tools, and that event names the call with `custom_tool_use_id`:

```typescript
{
  type: "user.custom_tool_result",
  custom_tool_use_id: call.id,
  content: [{ type: "text", text: text || "(no output)" }],
  is_error: isError
}
```

Two edge cases are covered in the reference loop. A tool that returns an empty string is reported as "(no output)". A tool that throws still gets a result: the text is `Tool failed: ${error}` and `is_error` is `true`.

A custom call that needs approval thus involves both ID fields in turn. The same `call.id` goes in `tool_use_id` for the confirmation and then in `custom_tool_use_id` for the result.